**Making a button in a chat widget do something on the server**

Tomás built a parcel list that appears in his email assistant's chat, with a "Delivered" button beside each parcel. Clicking it changes only the screen, and the stored data stays the same.

The UI State and Components Specification for the TypeScript email agent demo in `anthropics/claude-agent-sdk-demos` plans a route for this click. As a design spec, it states the intended protocol and does not document shipped code. Components handle presentation, while actions are the scripts that manipulate the data. When a component triggers an action, the client sends the server this WebSocket message:

```typescript
{
  type: 'component_action',
  instanceId: string,
  actionId: string,
  params: Record<string, unknown>,
  sessionId: string
}
```

Tomás's button should send `component_action` with all four other fields filled: `instanceId` for the component instance, `actionId` for the action, `params` for its inputs, and `sessionId`.